**Is it worth changing a library's catalog helper?**

The catalog helper at a public library runs on Claude Managed Agents. It checks shelf availability and opening hours, and every lookup returns almost at once. Its developer has heard that agents can keep talking while tools run and wonders whether to switch that on everywhere.

The feature in question is async tools, in beta on select models under the header `managed-agents-2026-04-01`. It helps when calls are long. When an agent's tool calls are all short, as these are, a session without async tools is simpler, so the helper can stay as it is.

A second case also points elsewhere. Suppose the library's interlibrary loan service runs its own tool loop and has slow calls. A developer who runs their own tool loop should use async tools on the Messages API instead of the Managed Agents version.